**Pull request: record tenant repair requests with a Claude API tool (Python)**

*Current behavior.* Our property-management service asks Claude to read a tenant's message and state how urgent the repair is. We then scrape the reply:

```python
match = re.search(r"urgency:\s*(low|medium|high)", reply_text, re.IGNORECASE)
urgency = match.group(1) if match else None
```

A staff member later types the ticket in by hand.

*Why change it.* A regex that pulls a decision out of model output is a clear sign that the decision should have been a tool call. We are recovering structure from free-form text, and that structure belongs in a tool schema, the definition of a tool's inputs. The schema enforces a JSON object with specific fields, whereas today we receive prose that happens to mention the urgency.

The manual step has a related cause. Claude can write that a ticket should be opened, but creating or updating a record is a side effect, and only a tool can perform it.

*The change.* This PR adds a user-defined client tool of our own, `open_repair_ticket`, with fields for unit, category and urgency. Claude's request arrives as a `tool_use` block that holds the tool name and a JSON object of arguments. Our code writes the ticket and reports the outcome in a `tool_result` block on the next request. The regex is deleted.

*What we now own.* A user-defined tool gives the developer two jobs: executing the operation and driving the agentic loop, which means running tools and sending results back while `stop_reason` is `"tool_use"`. Both are in this PR. Anthropic takes over execution only for server-executed tools such as `web_search`, where the application reads results instead of producing them.